Nothing in the request code of a tabletop campaign planner ever set how hard the model should work; the defaults of Claude Opus 4.6 were good enough. Its developer is now moving to Claude Opus 5.6 and wants to know which unwritten assumptions move with him.

Two of them change. The effort parameter, which steers how much the model thinks, defaults to `high` for Claude Opus 4.6 on the Claude API and to `medium` for Claude Opus 5.6. To stay at the earlier level, he has to set effort to `high` himself. Adaptive thinking, in which the model decides how much to think, is also always on in Claude Opus 5.6, whereas Claude Opus 4.6 offers adaptive thinking alongside a deprecated manual `budget_tokens` mode.

The token limits carry over: both models have a 1M-token context window and a 128K max output on the synchronous Messages API.